A script or CI job that manages Claude Platform resources may contain a line with `--prune`, `--upgrade`, `--lock-file`, `--force`, `--yes` or `--dry-run` following an `ant` invocation. All six are valid options of one command in the Anthropic CLI, the command used for agents, environments, skills, memory stores, vaults and deployments stored as version-controlled files. That command is `ant apply`.